An engineer at a camera maker has found a way to shrink video files, and he has written out each step of how it works. He has heard that software ideas often stumble at the eligibility stage and asks the company's IP specialist what would count in his favor.

She checks the § 101 screen, the US subject-matter eligibility check, in `/ip-legal:invention-intake`, a skill in the ip-legal plugin of Anthropic's claude-for-legal repository. For software and AI inventions it lists three green flags (✓):

- a technical improvement to the computer itself: new architecture, new training technique, new hardware/software interface or new security mechanism
- specific technical means, not just results
- an improvement to a technical field (image processing, compression, cryptography, robotics) with the technical means described

His write-up matches the third flag. A ✓ only clears that one screen, since the skill never concludes that an invention is patentable.